# Worked Example: Two Companies, One Four-Quadrant Page

Suppose an analyst needs single-page strip profiles, the company summaries used in pitch books, for two businesses: one publicly traded and one privately held. The fsi-strip-profile skill from the investment-banking plugin in Anthropic's anthropics/financial-services repository assigns content to four positions, all given in inches.

**Quadrant 1, at x=0.3, y=0.6, w=4.7, h=3.0.** Both profiles place Company Overview here. The quadrant states where the headquarters is, when the company was founded, its key stats and a business summary.

**Quadrant 2, at x=5.0, y=0.6, w=4.7, h=3.0.** Business & Positioning is also common to both. It covers what drives revenue, the products or services, the competitive position and the growth drivers.

**Quadrant 3, at x=0.3, y=3.7, w=4.7, h=3.5.** Key Financials lists revenue, EBITDA, margins, earnings per share and free cash flow, and adds valuation in the form of market cap, enterprise value and multiples. The analyst picks a table or a chart for this space, since the skill forbids showing both.

**Quadrant 4, at x=5.0, y=3.7, w=4.7, h=3.5.** The two profiles diverge at this point. The public company's page shows a chart of its stock price over one year along with its top shareholders. The private company's page instead reports recent developments, or ownership and M&A history.

Across both pages the grid is identical. Every quadrant has the same 4.7-inch width, the columns start at x=0.3 and x=5.0, and the bottom row is half an inch taller than the top row, at 3.5 inches against 3.0.